**Q: I'm on Pro with usage credits turned on. Claude Code's `/usage` shows `Unlimited` and no dollar amount. Does that mean the credits are free?**

No. `Unlimited` there means you haven't set a monthly spend limit. On Pro, Max, and Ultra plans, `/usage` includes a usage-credits row whenever usage credits are on, and what it displays depends on that limit. With a monthly spend limit set, the row gives your spend for the current month measured against it. Without one, the row reads `Unlimited` and omits the spend figure entirely. If you want to see the month's spend in that row, set a monthly spend limit.